**`/teleport` in Claude Code**

`/teleport` pulls a Claude Code cloud session into the terminal where you run it. The command first opens a picker so that you can choose the cloud session, and then it loads that conversation into the terminal. A shorter name, `/tp`, does the same thing. Using `/teleport` requires a claude.ai subscription.

```
/teleport
/tp
```